Step 9 of the `supplier-quote-request` skill in Claude for Manufacturing calls for one email draft per supplier, each addressed to that supplier only. It rules out a single email with every bidder in To or CC, because that hands each of them the competition's names. The RFQ package, the document suppliers quote against, travels as an attachment that the buyer adds, and the body of the email refers to it by title and revision.